**Choosing `SCREENSHOT_SIZE` for a computer toolset driver**

`SCREENSHOT_SIZE` is a constant you can define in a driver for Claude's computer use tool (the beta `BetaAbstractComputerToolset20260801` class in the Python and TypeScript SDKs) to record the size of every full screenshot the driver returns. Two rules govern the value. It stays the same from the start of the session to the end, and it has the same aspect ratio as the display. For a 2560x1440 display, 1280x720 satisfies the ratio.

```python
SCREENSHOT_SIZE = (1280, 720)
DISPLAY_SIZE = (2560, 1440)
```